When a risk that was accepted on a security control stops applying although nobody in the organization changed anything, one possible cause is new wording from Anthropic. Rewording a control's current value leaves an accepted risk on that value out of effect. The rule belongs to Security posture results, which the Compliance API returns from `GET /v1/compliance/organizations/{organization_id}/security_posture`, where accepted risks in effect appear under the statuses `failed_check_accepted_risk` and `attested_accepted_risk`.